Sandboxing is absent from the Python orchestration mode example for the Claude API, a script in which a lead agent delegates work to parallel subagents. When the model writes a command for the bash tool, the script executes it directly on the developer's own machine, with nothing isolating it. The example is fit for local experimentation in that state. Anyone adapting it for a purpose beyond that should add a sandbox first, and even local runs belong in a directory and environment that the developer is comfortable exposing.